Misplaced, mislabeled, oversized or wrongly encoded response files are invalid, and they leave a Safety Case `open` in Enterprise Frontier Safeguards (beta). When your answer to one of these investigation requests seems ignored, these are among the rules to check. The content must be plain JSON without a byte order mark and no larger than 256 kB. The file name and the `case_id` field must carry the same ID, the Safety Case's `id` that starts with `rvc_`. The location must be `<organization ID>/review-responses/<case_id>.json` in Google Cloud Storage or `review-responses/<case_id>.json` in Amazon S3.